# Decision guide: one marketplace name, two sources in Claude Code

Claude Code installs plugins from catalogs called marketplaces. When a new source carries a name that is already tied to another source, you choose which source to keep. The steps depend on the message.

**You saw `Marketplace "<name>" is already added from a different source`**

This comes from passing `--marketplace <source>` to the plugin install command, in a session or from the shell. The catalog fetched from that source shares its name with a marketplace you added earlier from somewhere else. Claude Code keeps the existing marketplace, and the plugin isn't installed.

| You want | Do this |
|---|---|
| The marketplace you already have | Install by name with `/plugin install <plugin>@<name>` |
| The new source | Run `/plugin marketplace remove <name>`, then retry the install |

**You saw `Cannot add marketplace "<name>": its source doesn't match its extraKnownMarketplaces entry in user or managed settings`**

Here the conflict is with a settings declaration. The `name` in the marketplace's `marketplace.json` already has an `extraKnownMarketplaces` entry in your user settings or managed settings, and that entry lists a different source from the one you gave. The add is refused, with nothing registered.

| You want | Do this |
|---|---|
| The declared source | Run `/plugin marketplace list` first, and add the source as the entry writes it only if the name is missing |
| The new source, declared in your user settings | Edit or remove the `extraKnownMarketplaces` entry, then add the marketplace again |
| The new source, declared in managed settings | Ask your administrator |